**A list that exists but isn't returned**

Code using the beta project tag endpoints of the Claude Admin API can meet a tag key that once had a list of values, for which the API now returns no list, and which nonetheless refuses certain values. Such a key was switched to any value. It has kept its list out of the API's view, and the values archived on that list continue to be refused.